Farida works in QA and wants a saved Claude Code prompt that includes a real shell command, run against a test file she picks each time.

Slash commands support inline bash execution, written as an exclamation mark followed by the command in backticks. The command can contain a positional argument such as `$1`, the first value typed after the slash command. The `/test-file` example in the command-development skill of the plugin-dev plugin (anthropics/claude-plugins-official) combines the pieces:

```markdown
---
description: Run tests for specific file
argument-hint: [test-file]
allowed-tools: Bash(npm:*), Bash(jest:*)
---

Run tests for $1:

Test execution: !`npm test $1`
```

The frontmatter names the expected argument and lists Bash scoped to npm and jest. Farida would invoke it as the example does:

```
> /test-file src/utils/helpers.test.ts
```